Six ratings on a 1-to-5 scale, plus an overall rating, summarize the quality of a private equity target's revenue. They cover the percentage of revenue that is recurring, net retention, how concentrated the customer base is, how stable the cohorts are, how durable growth is and the margin profile. Together they form the revenue quality score that Claude is told to produce in `unit-economics`, the skill Anthropic includes in the private-equity plugin of its anthropics/financial-services repository.